Folding an LLM grader's cost into the cost of the system being tested dampens the relative differences between the configurations, or arms, compared in a sweep across models and parameters, so the two costs belong in separate records. A flat assumed rate is also the wrong basis for per-trial cost, which should be built from logged token counts and the applicable per-token prices, counting any distinct rates for tool use, cached input or reasoning/thinking tokens. Both points come from the "Cost computed from recorded tokens" check in `audit.md`, the audit checklist of the eval-audit-and-sweep skill in Anthropic's "Picking the Right Model" workshop.